# Troubleshooting: one Claude Code response was suddenly slow

**Symptom.** A session that had been responding quickly produces a single turn that takes longer and costs more, then returns to normal.

**Background.** Claude Code manages prompt caching on its own unless you have disabled it. The cache lets the API reuse the part of a request that it already processed. Certain actions invalidate it, and the next response is slower and more expensive while the cache rebuilds.

**Check 1: Did the model change?** Every model has a prompt cache of its own. After a switch with `/model`, the whole request is recomputed, even though its content is identical to what the previous model saw. The switch can seem free at the moment you make it, and the cost shows up in the uncached turn that follows.

**Check 2: Did the effort level change?** On most models, each effort level also has a separate cache, so adjusting effort in the middle of a session recomputes the entire request. Some models keep the cache when effort changes, so this check does not apply to all of them.

**Check 3: Did the system prompt change?** The system prompt, which carries the core instructions and tool definitions, comes first in every request. The cache matches on the start of the request (the prefix), so altering the system prompt puts all later content behind a different prefix and invalidates everything.

**What is not the cause.** An ordinary new message does not invalidate the cache. Additions to the conversation leave the system prompt and project context cached.

**Resolution.** The slow turn is a one-time cost, and the new prefix is cached after it.